**If I bring my old chats into the company's Claude Enterprise workspace, they stay visible just to me, don't they? I wrote them on my personal plan.**

They don't. When a domain claim closes your personal Claude account and you choose "Bring what you can," your organization can access whatever moves, old conversations included, in the same way it can access the rest of its data. The organization's Primary Owner can export it, for example. Your organization's data retention policies also apply to the moved data.

Moving is permanent, so decide with this in mind: data transferred to the workspace can't be sent back to a personal account.